**Worked example: a CSV in, session files listed (Claude Managed Agents, Java SDK)**

A developer has `data.csv` on disk, an existing `agent` and an existing `environment`, and wants the agent to work on the CSV in a new session. The upload, session creation and listing below all use the beta namespace `client.beta()`.

The upload comes first, since a session mounts files by ID. `FileUploadParams` is imported from `com.anthropic.models.beta.files`. The session then receives the file through `addResource`, using `BetaManagedAgentsFileResourceParams` from `com.anthropic.models.beta.sessions`, with `/data.csv` as the mount path.

```java
var file = client.beta().files().upload(FileUploadParams.builder()
    .file(Path.of("data.csv"))
    .build());

var session = client.beta().sessions().create(SessionCreateParams.builder()
    .agent(agent.id())
    .environmentId(environment.id())
    .asyncTools(BetaManagedAgentsSessionAsyncToolsEnabledParams.builder().build())
    .addResource(BetaManagedAgentsFileResourceParams.builder()
        .fileId(file.id())
        .mountPath("/data.csv")
        .build())
    .build());
```

Once the work is done, the developer prepares a folder named after the session and asks for that session's files. `FileListParams`, from the same package as the upload params, takes the session ID in `scopeId` and the beta name `managed-agents-2026-04-01` in `addBeta`.

```java
var outDir = Files.createDirectories(Path.of("session_files", session.id()));
var page = client.beta().files().list(FileListParams.builder()
    .scopeId(session.id())
    .addBeta("managed-agents-2026-04-01")
    .build());
for (var entry : page.autoPager()) {
    if (!entry.downloadable().orElse(false)) continue;
    System.out.println(entry.filename() + " -> " + outDir.resolve(entry.id()));
}
```

The printed destination ends in the file ID. The agent or the uploader decided each `filename()`, so the developer shows it as a label and builds save paths from `entry.id()`.